After a batch of bad fasteners, a quality technician has an analysis pointing at the vendor, though nobody has signed off on it. She asks Claude to start looking for a replacement vendor right away.

The `supplier-quote-request` skill in Claude for Manufacturing blocks here. Her trigger is a supplier-caused flag, the record from the `root-cause-capa` skill saying that a supplier caused a nonconformance, and it is unapproved. The skill treats a supplier-caused determination as a commercially significant claim that needs a human owner before any sourcing action starts. Claude is told to report the unapproved flag as a finding that needs an owner and not to act on it.

A second block could also apply. If the flag has no `part_revision`, the skill stops, because its check of the drawing revision against the ERP item master cannot clear without one.